**Q: My repo's `.claude/settings.json` sets the default mode to bypass permissions, and after updating Claude Code it seems to do nothing. What happened?**

Claude Code 2.1.257 changed how that value is treated. Since that release, this setting is ignored when it appears in `.claude/settings.json` or `.claude/settings.local.json`:

```
defaultMode: "bypassPermissions"
```

It now gets the same treatment in those two files as `"auto"`, which is also ignored there. Moving the line from the shared file to the local one will not help, because both are covered. To get the mode, set it in user settings or managed settings, or pass `--permission-mode` when you start Claude Code.